**Help desk conversation: two people who can't connect Microsoft 365 to Claude**

**Ravi (Max plan, Outlook.com address):** I picked "Work or school account" for Claude's Microsoft 365 connector and my sign-in doesn't work.

**Support:** An Outlook.com address is a personal Microsoft account, and personal accounts can't sign in through that choice. Open Claude on the web, find Microsoft 365 in the list, click "Connect," choose "Personal account," and sign in when prompted.

**Ravi:** I mostly use my phone.

**Support:** Make the choice on the web first. After the connection exists, you can use it in Claude for iOS and Claude for Android too.

**Ravi:** What if it doesn't ask which account I want?

**Support:** That can mean Microsoft 365 is already connected. Disconnect, then connect again to switch accounts. Should the authentication popup fail to appear, an ad blocker or privacy extension might be blocking it, so disable those or try a different browser. Clearing cookies and cache is also worth a try.

**Mina (Team plan, company address):** My error is different. It says that an administrator must grant app permissions before I can connect.

**Support:** That message appears when someone connects a work or school account before admin setup is finished. Your organization's Microsoft Entra Global Administrator needs to complete consent.

**Mina:** Is that the only step?

**Support:** Not on your plan. For Team and Enterprise plans, the Claude organization owner must also enable Microsoft 365 in organization settings.